A TypeScript Agent SDK session can record its system prompt on the first request and reuse that recording afterward. To have the prompt rebuilt for each request, add `snapshot: false` to the `systemPrompt` object. A bare string has nowhere to carry that field, so a custom prompt is wrapped as `{ type: 'custom', prompt }`, where `prompt` is a string or an array of strings. Version 0.3.257 of the TypeScript Agent SDK is the minimum for that wrapper and for `snapshot`.

```typescript
import { query } from "@anthropic-ai/claude-agent-sdk";

const result = query({
  prompt: "Continue",
  options: {
    systemPrompt: { type: "preset", preset: "claude_code", snapshot: false },
  },
});
```